**"Add or change seats" for moving several Claude Team members to Standard**

"Add or change seats," reached through Organization and access and "Manage" under Total seats, is the tool for moving several Claude Team plan members from Premium to Standard. Set the Premium and Standard totals in one submission, and do not use the per-member Tier dropdown for this. The Premium total may go below the number of members currently assigned to it; those members are moved onto Standard seats automatically at renewal. The Standard total cannot be lower than the current billable members.